The Video SDK Windows runbook in the partner-built Zoom plugin (anthropics/knowledge-work-plugins) carries a warning about naming: "SDK/API names can drift by version; validate current names against docs/raw-docs before release." In practice, a name that was right for one version of the Zoom Video SDK may differ in another. The runbook therefore asks for a check of current names against the docs or the raw docs, and it places that check before release.